**S3 Inventory reports in an Enterprise Frontier Safeguards bucket**

A customer-held Amazon S3 bucket for Enterprise Frontier Safeguards (EFS) on Claude Platform produces inventory reports about its retained data. The Terraform setup file defines four S3 Inventory configurations. All run daily, include all object versions, use Parquet, and deliver into the bucket they describe.

| Configuration | Covers | Destination prefix |
|---|---|---|
| `anthropic-slab` | `slab/` | `inventory` |
| `anthropic-media` | `media/` | `inventory` |
| `anthropic-safeguards-slab` | `safeguards-data/slab/` | `safeguards-data/inventory` |
| `anthropic-safeguards-media` | `safeguards-data/media/` | `safeguards-data/inventory` |

Delivery depends on the bucket policy statement `S3DeliversInventoryReports`. It permits the service principal `s3.amazonaws.com` to put objects in the two destination folders, provided `aws:SourceAccount` is the bucket's account, `aws:SourceArn` is the bucket, and `s3:x-amz-acl` is `bucket-owner-full-control`. A separate statement, `RequireTls`, refuses any S3 action whose `aws:SecureTransport` is `false`.

Reports are short-lived. Lifecycle rules expire them at 14 days, and their noncurrent versions 3 days later. In the four inventoried folders, noncurrent versions also expire after 3 days. Two rules apply bucket-wide: incomplete multipart uploads are aborted 7 days after initiation, and expired object delete markers are removed.

Anthropic's `maintenance` IAM role reads the reports through its policy, `anthropic-maintenance`. That policy also allows reading the bucket configuration and reading, writing and soft-deleting objects under `slab/`, `media/` and `slab-manifest/`, along with the matching `safeguards-data/` folders. Soft deletion means `s3:DeleteObject`; the role never receives `s3:DeleteObjectVersion`. Its `kms:GenerateDataKey` and `kms:Decrypt` grants work only through S3. One grant, `s3:ListBucketMultipartUploads`, covers a call that Anthropic did not make when the file was written; it is included so that later use needs no update.